On a whiteboard, an engineer building a board-game rules helper for iPad has sketched a timer that renews the app's Claude credential, plus a class that talks to Apple's device-integrity service. Neither needs to be built.

App Attest is the way for an iOS or macOS app to call the Claude API from the device with no embedded key, and apps reach it through the Claude for Foundation Models Swift package. The first time the app uses Claude on a device, the package runs the attestation flow automatically. When a token expires, which happens after 1 hour, the package requests a new one. The engineer writes no attestation code; he passes his app integration's client ID to `.appAttest(clientID:)`.

His schedule should allow for the package's status: it is in beta, it requires the OS 27 betas, and its APIs might change during the beta.